**Worked example: vetting a package with the Socket plugin for Claude**

Suppose a developer is about to add a package from PyPI to a project and wants to check it first. The Socket plugin from the Claude marketplace fits this case, since its listing names PyPI alongside npm and Cargo, "and more," as places whose packages can be audited. The listing also claims zero setup and says the audit takes place inside the chat with Claude.

Having added Socket to Claude, the developer gives one command asking for the package to be audited. The only tool named on the plugin's listing is `depscore`.

Socket's MCP server, so called because it is built on the Model Context Protocol, evaluates the package automatically for:

- vulnerabilities and malware
- supply chain risks
- code quality and maintenance
- license compliance

By the listing's account, that single command makes Claude return detailed security scores on a 0–100 scale across five critical dimensions. The four evaluation areas above and the five scored dimensions are given as separate counts, and the listing does not spell out the five.

With the scores in the chat, the developer decides whether to adopt the package. This is the use the listing describes: informed decisions that keep risky dependencies out before they hit production. A colleague weighing an npm or Cargo package could follow the same steps.